Provisional mode is how the ip-legal plugin's `infringement-triage` skill, in Anthropic's claude-for-legal repository, runs when the user says "provisional" instead of configuring a practice profile. Claude performs the triage normally under generic defaults: middle risk appetite, lawyer role, US jurisdiction and no playbook, which means a full analysis rather than matching against a position list. The reviewer note and every finding block carry a `[PROVISIONAL]` tag, and the output closes by recommending `/ip-legal:cold-start-interview` for calibrated output.